**A person's plugin asking under sec-default**

Under Claude Code's sec-default mod, a person's own plugin may ask on `tool.check` over an allow, or over an ask that names nothing, and its ask stands because it is stricter. It is held, with the notice, over an ask naming a settings rule (`rule`), a classic hook (`hook`), a setting whose own check asked (`setting`), an organization's ask cap on the tool (`ceiling`) or a plugin, and over one a host answers (`e.approver` is `host`). As for any hook's ask, a rule for the whole tool is not kept, and a narrower rule the person saves settles nothing while the hook asks.